**For our Claude Office add-in gateway, I figured running LiteLLM on `latest` keeps us safest. My colleague wants to freeze an old build that works. Who's right?**

Both approaches have a problem. A LiteLLM gateway for Claude for M365 should run a current stable release, pinned to an exact version or image digest instead of `latest`, and it should be upgraded when LiteLLM publishes a security fix.

Freezing an old build is risky because older LiteLLM releases have known flaws, including ones that let callers run commands on the gateway host. The `latest` tag has its own history: for part of October 21, 2026, it pointed to a compromised Docker image. When choosing a version to pin, never pick PyPI 1.82.7, 1.82.8, or 1.107.0, which contained credential-stealing malware.